A retailer on Slack Enterprise Grid let its logistics division install Claude in the division's own workspace. Later the company connected the Grid to Claude with an org-wide installation that includes the same workspace. The division is now being wound down, and its administrator plans to uninstall the app to clear out what Claude stored.

With Claude Tag, the order of steps decides the outcome. If she only uninstalls the workspace's own installation, Claude keeps working there through the org-wide one, and the data might not be deleted. To have it deleted, she asks a Slack Org Owner or Org Admin to remove the workspace from the org-wide installation, and she uninstalls only after that.

An administrator with the opposite goal, keeping the workspace's Claude data, leaves the workspace's own installation in place.